Zero data retention (ZDR) eligibility for Claude structured outputs is qualified. Prompts and Claude's outputs are not stored. The JSON schema is the only thing cached, and it stays cached for up to 24 hours since its last use. Strict tool use, meaning tools that set `strict: true`, falls under the same terms, since it uses the same grammar pipeline. Restrictions apply to Covered Models.